Keep it on your server, leave it out of source code, and copy it the moment it appears, since the Claude Console won't show it a second time. These handling rules cover the secret with which a confidential client authenticates for signing in with Claude (beta). You generate it from the app's **Client authentication** tab by following the prompts after clicking **Create client secret**.